**What fires for chat messages, and what fires for command channel messages, in a Windows Zoom Video SDK app?**

They are separate groups on `IZoomVideoSDKDelegate`, the event interface described in the Zoom plugin's Windows delegate reference. Chat has three callbacks: `onChatNewMessageNotify` when a new message arrives, `onChatMsgDeleteNotification` when a message is deleted, and `onChatPrivilegeChanged` when chat privilege changes. The command channel has two: `onCommandReceived` delivers the sender and the command string, and `onCommandChannelConnectResult` reports whether the channel connection succeeded.

```cpp
void onCommandReceived(IZoomVideoSDKUser* sender, const zchar_t* strCmd) override {
    // Called when command received
}

void onCommandChannelConnectResult(bool isSuccess) override {
    // Called when command channel connection result
}
```